**Is `claude-mythos-preview` left out of Anthropic SDK tracing because it's a preview?**

*I'm also checking the 5-series IDs before we commit to an evaluation.*

No, `claude-mythos-preview` is a supported model for OpenTelemetry tracing in the Anthropic SDK, which records SDK requests and tool runner tool uses as spans. Apart from the Claude 4.x models that the feature also supports, the supported IDs by family are:

- Opus: `claude-opus-5`, `claude-opus-5-5`, `claude-opus-5-6`
- Sonnet: `claude-sonnet-5`, `claude-sonnet-5-5`, `claude-sonnet-5-6`
- Haiku: `claude-haiku-5-5`
- Fable: `claude-fable-5`, `claude-fable-5-1`, `claude-fable-5-2`
- Mythos: `claude-mythos-5`, `claude-mythos-5-1`, `claude-mythos-5-2`, `claude-mythos-preview`

The suffixes differ between families: Opus and Sonnet continue with `-5-5` and `-5-6`, whereas Fable and Mythos continue with `-5-1` and `-5-2`.